**Models that support thinking**

Thinking, the Claude Platform feature that lets Claude reason before it answers, is supported on these models: `claude-fable-5-2`, `claude-mythos-5-2`, `claude-fable-5-1`, `claude-mythos-5-1`, `claude-fable-5`, `claude-mythos-5`, `claude-mythos-preview`, `claude-opus-5-6`, `claude-opus-5-5`, `claude-opus-5`, `claude-sonnet-5-6`, `claude-sonnet-5-5`, `claude-sonnet-5`, `claude-haiku-5-5`, `claude-haiku-4-5-20251001`, `claude-opus-4-8`, `claude-opus-4-7`, `claude-opus-4-6`, `claude-sonnet-4-6`, and `claude-opus-4-5-20251101`. That makes twenty model IDs across the Fable, Mythos, Opus, Sonnet, and Haiku families.